**Q: I change instructions and effort mid-conversation. Can I list Claude Sonnet 5 in `fallbacks`? Effort is just a parameter, so surely that part is fine.**

Claude Sonnet 5 won't work for either use. In server-side fallback (beta, Claude API), a request with mid-conversation changes needs every listed model to support `system` messages, and Claude Sonnet 5 doesn't support them.

Per-message effort is itself delivered as a `system` message, so it falls under the same requirement. A conversation that uses it also rules out Claude Sonnet 5 as a list entry.

Watch for a quieter case too: Claude Opus 4.8 ignores per-message effort and raises no error, so an attempt on that model won't follow your per-message setting.